Ingrid is porting a game's save system and needs Claude to dig through dozens of legacy files first. She worries that all the reading will crowd out the conversation where the real design decisions happen.

Subagents address this in Claude Code cloud sessions. Claude can spawn them with the Agent tool and hand off research or parallel work, which then happens in a separate context window. The main conversation stays lighter as a result.

Ingrid's team has already defined its own subagents in the repository's `.claude/agents/` directory, and those load automatically in a cloud session. One exception deserves attention. In a project, where Claude starts and keeps track of many cloud sessions for one body of work, whether a repository's subagents load depends on the thread, so she should check that before relying on them there.